**The `attempts` field**

`attempts` counts the fix attempts made for one finding in `patches.json`, the working record of the Claude Security plugin for Claude Code. It applies to units with status `patch_written` or `declined`. The value is 1 for any unit whose generator was dispatched and 2 for one that went through the revision round. It may be 0 only for a declined unit whose workspace could not be opened. On a `skipped_stale` unit the field is ignored.

```json
"attempts": 1
```